**Questions and answers on keys and data for self-hosted custom tools**

These answers concern Claude Managed Agents (beta) when a worker in your self-hosted sandbox runs custom tools, the tools that your own code implements.

*Does the worker host need my Claude API key?*
No. Results are posted under the environment key, which leaves the API key off that machine. On Claude Models on Google Cloud (Anthropic managed) the credential differs: you write your own worker, and it uses Google Cloud credentials instead of the environment key.

*What can a tool served by the worker access?*
It can use whatever the sandbox was configured with, namely its internal services, credentials and network egress. Running in the worker grants nothing further.

*Is Managed Agents eligible for zero data retention?*
It is not eligible for zero data retention (ZDR), apart from self-hosted Managed Agents under Legacy ZDR.

*How long do transcripts last?*
A session is a stateful resource, and its transcript stays until you delete it.

*What passes between the agent and the worker for a call?*
The agent emits `agent.custom_tool_use` and waits. The code serving the tool, in this case your worker, answers with a matching `user.custom_tool_result`. If nothing serves a declared tool, the session pauses with a `requires_action` stop reason until the result is posted.